**Permanent rules and rules that appear later**

After adopting system messages inside the conversation, the builder of a museum tour guide asks whether the opening prompt should be emptied and everything moved into the chat.

It should not. In the Claude Messages API, the top-level `system` field works together with mid-conversation system messages (entries with `"role": "system"` in `messages`) and remains the place for instructions covering the whole conversation. Keep the mid-conversation kind for instructions that matter only later, or that must be added without invalidating the cached prefix, the unchanged start of the prompt that prompt caching reuses.

```python
client = anthropic.Anthropic()

response = client.messages.create(
    model="claude-opus-5-6",
    max_tokens=1024,
    system="You are a museum guide. Keep answers under a minute of speech.",
    messages=[
        {"role": "user", "content": "Where should I go next?"},
        {"role": "system", "content": "The sculpture hall closed at 3 p.m. today."},
    ],
)
```

In this Python example the guide's persona is permanent, while the closure is news. On a model without mid-conversation support, use the top-level field or migrate to a supported model.